**Pull request: stop replaying oversized conversations on every turn**

*Problem.* Our Java and Go agents use the Claude SDK thread helper for message threads (Messages API, beta header `message-threads-2026-08-12`). A thread lets us send only new messages each turn. When a continue request returns 404 with `thread_not_found`, the full conversation is replayed in a new create request. On a few very large sessions, the continue request right after a replay gets a 404 again, and the helper then replays on every turn.

*Diagnosis.* A 404 immediately after a replay suggests that the API might be unable to store that conversation. The remedy is to send it without `thread`.

*Change.* We create the helper with the option `unsupported_request_behavior` set to `continue_unthreaded`, spelled per language:

- Java: `unsupportedRequestBehavior` with `CONTINUE_UNTHREADED`.
- Go: `UnsupportedRequestBehavior` with `BetaMessageThreadUnsupportedRequestBehaviorContinueUnthreaded`.

For teams that copy this change, TypeScript and PHP also name the option `unsupportedRequestBehavior`. C# uses `UnsupportedRequestBehavior` with `ContinueUnthreaded`, and the Ruby value is the symbol `:continue_unthreaded`.

*Note for reviewers.* Repeated 404s in the service that uses async tools may have another cause. A `tool_result` block with `status: "running"`, or a later `tool_result` for the same call, can return `thread_not_found` on a continue request, including one sent just after a replay. That pattern doesn't always mean the conversation couldn't be stored. Such blocks belong in the create request with the rest of the conversation, because a create request accepts any result that an unthreaded request accepts. Check for these blocks before blaming conversation size.